About 40-60 seconds for a simple PDF, roughly 1-2 minutes for a simple 2-slide PowerPoint deck with charts, and around 2 minutes for an Excel file with charts and formatting: those waits were observed in a Claude Cookbook Python notebook published October 14, 2025, which defaults to `claude-sonnet-4-6`. A very complex document can run past them. The figures describe files produced on the Claude API with Skills, the beta feature that packages instructions and helper code and runs it with the code execution tool.